**Q: When Base44 tried out Claude Fable 5, what did they notice that was different from the models they'd used before?**

Two things stood out to Base44's team, according to Anthropic's July 2026 customer story. First, Claude Fable 5 finished tasks in far fewer turns. Second, it built more complete apps from the first prompt, including the edge cases that earlier models skipped. Base44 is a vibe-coding platform that runs each new Claude model through evals across different app types, measuring latency, cost, and build errors. After seeing those two results, the team pointed Claude Fable 5 at rebuilding the Base44 system prompt, a task it had previously reserved for its most senior engineers.